**Q: I've always compared models on token price. Isn't that how Zendesk tells its customers to think about model cost too?**

No. Abhinay Kathuria, Director of AI/ML at Zendesk, argues to Zendesk customers that token price alone is the wrong measure. In Anthropic's Zendesk case study he said: "You can't just look at token price in isolation. You have to look at the cost per task." His argument follows Zendesk's model testing for its custom agents, in which Claude Sonnet 4.6 needed fewer steps to reach a decision. Kathuria said a competitor model might take four or five planning turns to reach the same conclusion, while Sonnet could handle a lot of those in one shot.